After a crop-planning app made its rainfall lookup available to Claude's scripts, every request from the "check forecast" button began failing with status 400. That button still insists on the rainfall tool by name.

The conflict comes from programmatic tool calling, in which Claude's code calls tools from a code execution container (`code_execution_20260120` or later, on models such as `claude-opus-5-6`). A tool's `allowed_callers` field lists who may invoke it. When `tool_choice` names a tool whose list omits `"direct"`, the Claude API answers with an HTTP 400 `invalid_request_error`.

Two fixes exist. The developer can keep the button's `tool_choice` and add `"direct"` to the tool:

```json
"allowed_callers": ["direct", "code_execution_20260120"]
```

Alternatively, he can take the tool out of `tool_choice` and let Claude call it from code. In neither case can `tool_choice` force the programmatic route for a specific tool.